**Signing in to Google Cloud's Agent Platform with Entra ID and no system browser**

Organizations that use Microsoft Entra ID can have Workforce Identity sign-in in Claude Desktop on 3P handled by the operating system's identity broker on macOS and Windows, replacing the system browser. This path removes the need for a loopback redirect URI, while the exchange of tokens at `sts.googleapis.com` stays as it is. It requires `https://login.microsoftonline.com/TENANT_ID/v2.0` as the `issuer` value inside `inferenceVertexWorkforceOidc`. The administrator turns it on by setting the key `inferenceVertexWorkforceAuthFlow` to `broker`.